**Q: My colleague says the Intuit Accountant Suite connector is read-only, so Claude can pull reports but can't enter anything in a client's books. True?**

Your colleague is mistaken. The Intuit Accountant Suite connector can write to QuickBooks client books as well as report on them. It can record bills, expenses, payments, deposits, transfers and adjusting journal entries. On the billing side, it can create, update, send and duplicate invoices and estimates, and it can set up recurring invoices. You control how these actions happen, because you choose which ones Claude can take on its own and which need your approval. Completed work appears in a full audit log.